**When Claude Support can't refund a charge because Apple processed it**

Some Claude subscription charges are out of the Claude Support team's reach: it can neither see into nor refund a payment made through the Apple App Store. Apple took that payment, so the review and any refund come from Apple alone, and approval is at Apple's discretion. A subscription falls into this group if you paid for your plan on Claude for iOS.